Claude Desktop on third-party (3P) is the setup in which an organization sends Claude Desktop's inference through a provider that the organization configures. Anthropic's changelog entry of Dec 10, 2026, titled "Memory controls for Claude Desktop on third-party (3P)," announced a new option for admins of this setup: they can now turn off Claude's memory outside Code. The entry is filed under the Desktop surface and the IT and admins department.